**Beta status of Managed Agents session budgets**

Session budgets, which put a platform-enforced dollar cap on one Claude Managed Agents session, are a beta feature on all Managed Agents models. Using them requires this beta header value:

```
managed-agents-2026-04-01
```

Three platforms offer them, each in beta: the Claude API, Claude Platform on AWS, and Claude Models on Google Cloud (Anthropic managed). The Messages API does not have session budgets; task budgets are its alternative.